**Q: I exported the gateway variables for Claude Code in one terminal and figured they were now set machine-wide. But a new terminal doesn't have them, and neither does the editor I opened from the dock. Why?**

A shell export isn't machine-wide. It covers the terminal session where you ran it and the programs started from that session, which leaves out an editor opened from the dock or the Start menu.

For new terminals, copy the lines that set your LLM gateway's address and credential into your shell profile, such as `~/.zshrc`, `~/.bashrc`, or `$PROFILE` in PowerShell. In Bash or Zsh, using your gateway team's values:

```bash
export ANTHROPIC_BASE_URL=https://llm-gateway.example.com
export ANTHROPIC_AUTH_TOKEN=sk-gateway-key
```